Which escalations came in since yesterday, and which are still waiting on a human? A support agent can get both answers without scrolling back through the escalations channel by asking Claude Tag for the queue. The request works at any time and for any period: Claude gives a summary of the posts from that span and identifies the escalations that a person still has to handle.